**Q: `onUserJoin` is the right place to subscribe to someone's video in the Zoom Video SDK for Windows, yes? I'm doing that and `subscribeWithView` returns error 2.**

No, that is too early. Error 2 from `subscribeWithView` means the video wasn't ready when you subscribed. The Windows troubleshooting guide in the Zoom plugin for Claude says to subscribe in `onUserVideoStatusChanged`, not `onUserJoin`, and only once the user's video status reports `isOn` as true:

```cpp
void onUserVideoStatusChanged(..., userList) override {
    for (auto user : userList) {
        if (user->GetVideoPipe()->getVideoStatus().isOn) {
            user->GetVideoCanvas()->subscribeWithView(hwnd, ...);
        }
    }
}
```

The `hwnd` argument is the window handle passed to the subscription.